The Anthropic SDK runs the exchange and refresh loop of Workload Identity Federation, in which a workload trades its identity provider's JWT for a short-lived Anthropic access token. Application code builds the client without an API key and makes Claude API calls in the ordinary way. The SDK attaches the federated token to each request and repeats the exchange before that token expires. Sending the underlying token-exchange HTTP request by hand is useful for debugging, or for a language that has no SDK support.